`type` values that a handler has never seen must not be dropped by an integration that ingests the full Compliance API Activity Feed. The handler, the code that processes each element of the response's `data` array, passes such activities through. For Security posture, the value in question appears like this:

```json
"type": "org_security_control_attestation_updated"
```

A full-feed request already returns these activities, so whether they reach the security information and event management (SIEM) system depends on the handler forwarding a `type` outside its known list.